**A directory the tools cannot create (Bedrock Managed Agents, beta)**

The tools of a Managed Agents session on Amazon Bedrock run as a particular user. If the directory set as `working_directory` is absent and that user is not allowed to create it, trying again does not help. Either modify the sandbox or open a new session pointing at a different path. The error's `path` shows the directory in question, unless it could not be determined, in which case it is null. The error type to match on is `working_directory_error`.